**Asking for today's interval first**

Missing the current preventive maintenance (PM) plan does not cancel the step that proposes a change to it. The step takes a reduced form instead, becoming a recommendation that opens by asking what today's interval is. With or without the plan on hand, the PM-plan-adjustment step remains part of the run. This fallback is set by breakdown-to-next-report, the skill in the Claude for Manufacturing plugin that chains `breakdown-diagnosis` with `daily-production-report`.